**Tools that conflict with `computer_toolset_20260801`**

A `computer_toolset_20260801` entry, the toolset form of Claude's computer use tool, excludes two kinds of neighbor from its request. The first is a `computer_20251124` entry, an earlier version of the computer use tool. The second is any other tool whose name is `computer`. Neither can be declared in the same Claude API request as the toolset, so check the `tools` array for both before adding it.